`acceptEdits`, a permission mode in the Claude Agent SDK for TypeScript, stopped covering the `mv` command in version 0.3.340. In that mode an `mv` call now goes to `canUseTool`, the app's permission callback, unless a permission rule allows it. A rule like this one lets it through:

```text
Bash(mv *)
```